**Q: I'm wiring up log collection for Claude Code self-hosted runners. My plan is to parse JSON from stderr, since that's where fatal errors go. Good?**

Both assumptions are off. The runner writes plain-text lines rather than JSON. Once logging is initialized, its lifecycle log, including `[runner:fatal]` lines, goes to stdout, and debug output goes to stderr. Base directory failures are the exception, because they print to stderr before logging is initialized.

You need both streams. Capture them with `--log-file` or with your platform's log collection. Using `--log-file` also lets `self-hosted-runner doctor` tail them. Self-hosted environments are in public beta on Team and Enterprise plans.